# Worked example: retiring a Vertex AI secret in Claude for M365

An IT team runs the Claude Office add-ins on the Vertex AI direct path, signing in through Anthropic's Microsoft Entra application. During setup, they wrote `google_client_secret` to users' Entra extension attributes. Those attributes are directory data, not a secret store, so colleagues and applications that can read a full profile have likely been able to read the secret. The team retires it in three stages.

**Stage 1: set up a replacement route.** They run `/claude-for-msft-365-install:bootstrap` to build a bootstrap endpoint and put `bootstrap_url` and `entra_sso=1` in the manifest. The endpoint checks the Entra token's signature, issuer and audience, then answers with that user's values only. No separate app registration is needed. The team confirms that users connect this way before continuing.

**Stage 2: empty the attribute.** They write a JSON `null` to it. Non-secret values such as `gcp_project_id` and `gcp_region` can stay in attributes.

**Stage 3: replace the secret where it was issued,** so that any copy taken from the directory becomes useless. For a `gateway_token`, the endpoint would hand the new value to connected users. A Vertex AI connection is not updated by the endpoint, so the team proceeds in this order:

1. Leave the old `google_client_secret` enabled while the endpoint returns the new one.
2. Warn users that logging out deletes saved Claude for Outlook conversations and writing style.
3. Ask Vertex AI users to log out and sign in again.
4. Disable the old secret.

A user who skipped step 3 still holds the old secret, and the add-in logs that user out when Google refuses it.